**Checklist weights compared with report points in claude-md-improver**

The claude-md-improver skill, from the CLAUDE.md Management plugin in anthropics/claude-plugins-official, describes its six quality criteria for CLAUDE.md files in two ways. Its quick assessment checklist gives each criterion a weight and a question. Its "CLAUDE.md Quality Report" gives each criterion a maximum score.

| Criterion | Checklist weight | Checklist question | Report maximum |
|---|---|---|---|
| Commands/workflows | High | Are build/test/deploy commands present? | 20 |
| Architecture clarity | High | Can Claude understand the codebase structure? | 20 |
| Non-obvious patterns | Medium | Are gotchas and quirks documented? | 15 |
| Conciseness | Medium | No verbose explanations or obvious info? | 15 |
| Currency | High | Does it reflect current codebase state? | 15 |
| Actionability | High | Are instructions executable, not vague? | 15 |

Four criteria are weighted High, but only two of them are worth 20 points. Currency and actionability are High in the checklist yet carry the same 15-point maximum as the two Medium criteria. The six maximums add up to 100. Detailed rubrics are kept in `references/quality-criteria.md`.

A file's score maps to a letter grade. An A (90-100) is comprehensive, current and actionable. A B (70-89) has good coverage with minor gaps. A C (50-69) has basic info but lacks key sections. A D (30-49) is sparse or outdated, and an F (0-29) is missing or severely outdated.

The report begins with a summary of files found, the average score out of 100 and the number of files needing update. A file-by-file assessment follows, in which each file receives its score and grade, the per-criterion table, a list of issues and recommended additions.